**I'm on a remote box over SSH and want a higher plan tier. Will `/upgrade` work with no browser?**

Normally, Claude Code's `/upgrade` command opens the upgrade page in your browser, where you switch to a higher plan tier. When no browser can open the page, as over SSH, the command prints the page's URL above its sign-in prompt, so you can copy the address and open it on a machine that has a browser.

Printing the URL requires Claude Code v2.1.323 or later. If you're unsure which version the remote machine runs, `/status` shows it.